**On-call card: taking access away in a Keycloak realm for Claude Managed Agents**

Use this card when Keycloak is the authorization server for a self-hosted Claude Managed Agents deployment and something should lose access to the MCP server. In this setup, every agent and subagent has its own Keycloak user, and the deployment's key set is stored in both the identity provider and the deployment's client.

**An agent must stop: disable.**
Get the list of users from the deployment's operator, and disable each one. Access may not end immediately. A token that Keycloak has already issued can work for 5 more minutes. The exception is an MCP server that introspects the token each time.

**A key has left the key set: replace twice, then save.**
Act at once when a new key set arrives.

1. Replace the set in the identity provider, where it's pasted into **Validating public key**.
2. Replace the set in the deployment's client, where it's imported on the **Keys** tab as a **JSON Web Key Set**.
3. Open that client's **Settings** tab and click **Save**.

Without the third step, a removed key can keep working.

**Testing has ended: delete.**
The realm's tests use a test agent, added like any other agent but given the role of every scope. As long as its user exists, any person who can start that agent's sessions has all of the MCP server's scopes. Delete the user after any round of testing, and add it again with the same steps when the tests are next due.